**Weird one: I changed only the model from `claude-sonnet-4-6` to `claude-opus-4-7` and my unchanged prompt counts as many more tokens. Why?**

The tokenizer changed. Claude 4.7 and later models, along with Claude Mythos Preview, use a newer tokenizer, and the same input text comes out to approximately 30 percent more tokens than on earlier models. That percentage is approximate: the exact increase depends on the content and the shape of the workload, so multiplying old counts by a fixed factor isn't dependable. Run your prompts through the Claude token counting endpoint (`messages/count_tokens`) again with the model you plan to use, and stop reusing counts that were measured against earlier models.